Whether an MCP tool may perform destructive updates is something a server can communicate to its clients with a boolean tool annotation. The default is true, so the starting value says that destructive updates are possible. The value is only a hint about behavior and offers no security guarantee, which is why security-critical decisions in a client should not depend on it alone. In the best practices reference of Anthropic's mcp-builder skill (`anthropics/skills` repository), this annotation is named `destructiveHint`.